**Where should a cart count or the current time go in a commerce agent's prompt?**

A shopper's name, the cart count, the current page and the clock all change between requests, so placing them in the static system text or the tool definitions would defeat the prompt cache. In the anthropics/commerce-agents reference agents they travel in the context message, which the turn loop appends to the conversation once per turn. A request id is different: it has no place in the context message or anywhere else in the prompt. This guidance comes from the commerce-prompt-caching skill in the commerce-builder plugin.